**The `SendFeedback` tool in Claude Code**

`SendFeedback` was introduced in Claude Code 2.1.247 on August 26, 2026. With this tool, Claude could draft a feedback report when something went wrong in a session. The user then reviewed the draft and sent it from `/feedback`. The `feedbackDrafts` setting turned the behavior off.